**Q: What does the memory delete request look like on Google Cloud, the Anthropic managed setup? I can't work out where my project and workspace go.**

Both go in the URL. On Google Cloud (Anthropic managed), the beta Delete a Memory request is sent to `claude.googleapis.com`, with the project, the `global` location and the workspace ID placed ahead of `/invoke/v1/memory_stores/...`:

```bash
curl https://claude.googleapis.com/v1/projects/$ANTHROPIC_GOOGLE_CLOUD_PROJECT/locations/global/workspaces/$ANTHROPIC_GOOGLE_CLOUD_WORKSPACE_ID/invoke/v1/memory_stores/$MEMORY_STORE_ID/memories/$MEMORY_ID \
    -X DELETE \
    -H 'anthropic-version: 2026-10-21' \
    -H 'anthropic-beta: agent-memory-2026-07-22' \
    -H "Authorization: Bearer $(gcloud auth application-default print-access-token)"
```

The bearer token is the output of `gcloud auth application-default print-access-token`. Fill `$MEMORY_STORE_ID` with the `memstore_...` ID and `$MEMORY_ID` with the `mem_...` ID. As written, the command deletes unconditionally, since it omits `expected_content_sha256`.